Priya is choosing a robot vacuum and has four store pages open in her browser. She keeps flipping from tab to tab, and by the fourth page she has forgotten what the first one said.

Claude in Chrome, Anthropic's browser extension for paid plan subscribers, fits this job. It reads the specs directly from each open product page, normalizes them into consistent columns, and builds a comparison table in a Google Doc. Priya then reads one table in place of four differently arranged pages.

She leaves the product pages open, logs into Google Docs, and writes a request such as: "I have the vacuum pages open in different tabs. Look at each one, pull out the specs, and put them in a Google Doc so I can compare them side by side." Claude moves between the tabs and drafts the document.